A pet-food company is about to deploy the pods that connect Claude to its recipe-formulation tools, and the identifiers in the config file passed through three people's notes on the way. The engineer wants one reliable check before going further.

For a Claude Enterprise MCP tunnel, that check is done by a person. Ask an Owner to open the tunnel's page in claude.ai and compare the tunnel ID and domain shown there with the ones in the deployment's config file. The tunnel stack's setup component has no way to detect a wrong domain, so the comparison can't be left to it.

Which file to compare depends on the deployment method. With Helm it's `values.yaml`, and with Docker Compose it's `.env`. The Helm lines look like this:

```yaml
tunnel:
  id: tnl_01...
  domain: abc123.tunnel.anthropic.com
```